# Design note: identity-provider groups in Claude Enterprise

**Scope.** This note covers how groups reach a Claude Enterprise organization that uses SCIM directory sync, and where each setting is controlled.

**Two origins.** An admin can create a group manually, or the identity provider can supply it through SCIM. With directory sync on, provider groups arrive automatically and are marked with a sync indicator. A "SCIM Sync" button next to "Add group" triggers a manual refresh.

**Division of control.** The provider owns a synced group's membership, and the group can't be renamed or deleted from Claude. Custom role assignments and spend limits work on synced groups the same way they work on manual ones.

**Flat membership.** Claude supports direct memberships only. If the provider places one group inside another, that relationship is ignored when memberships are pushed, and only direct members appear. Certain providers flatten nested memberships before pushing them, and in that case members of child groups appear as direct members. Confirm your provider's SCIM behavior before relying on either outcome.

**Capacity.** Each organization can have up to 1000 groups. A member can belong to any number of them, though more than 250 can slow performance.

**Parent and child organizations.** Groups, their membership, and SCIM sync are managed at the parent organization level and shared across child organizations. Visibility settings, which decide whether members can discover a group, share with it, or see its members, are the exception. They are configured per organization, and a change in one organization leaves every other one untouched.